# Troubleshooting: the plan doesn't change between synthetic test cases

**Applies to:** the Python notebook in the Claude Cookbook recipe "Generate synthetic test data for your prompt template" (published August 16, 2024), which uses the Claude API with `claude-sonnet-5-5`.

**Symptom.** You generate another test case, print `planning_text`, and see the same plan as in the previous round.

**Background.** The plan is the `<planning>` block that Claude writes for a prompt template. It starts by summarizing the template and its creator's goals. After that it covers each variable, describing who would provide the value in production and what a realistic value looks like.

**Cause.** This is how the parsing code is written:

```python
planning_match = re.search(r"<planning>(.*?)</planning>", result, re.DOTALL)
if planning_match and not planning_text:
    planning_text = "<planning>\n" + planning_match.group(1).strip() + "\n</planning>"
```

The regular expression looks for the text between the planning tags in `result`, the response text. The assignment, which strips that text and puts the tags back around it, runs only when two conditions hold: a planning block was found, and `planning_text` is still empty. Once a plan is saved, `not planning_text` is false and the line is skipped. This protects an existing plan, including one edited by hand, from being overwritten, so later test cases follow the same plan.

The generation side matches this. When a plan is passed in `get_test_data(prompt_template, USER_EXAMPLES, planning_text)`, the notebook's helper appends it to the prompt and tells Claude to follow that plan instead of writing a new one.

**What to do.** If you want consistent test cases, leave the code alone. If you want different characteristics in the data, edit the text in `planning_text` and pass the edited version to `get_test_data`.